**`claude plugin marketplace remove --scope`**

`claude plugin marketplace remove` is the Claude Code command for removing a plugin marketplace. In version 2.1.152 (May 27, 2026) it began accepting a scope flag with three possible values:

```
--scope user|project|local
```

The addition was made for symmetry with `marketplace add`, `install` and `uninstall`.